# Briefing: organization-level settings in the Claude API beta

Four groups of endpoints in the Claude API beta reference deal with settings for the organization, or for a Google Cloud project, with no workspace or user in the path.

**Rate limits.** List Organization Rate Limits, `GET /v1/organizations/rate_limits`, lists the Messages API rate limits for the organization.

**Compliance Settings.** A single path serves both reading and writing. `GET /v1/organizations/compliance_settings` retrieves the organization's Compliance Settings, and `POST /v1/organizations/compliance_settings` updates them.

**IP allowlist.** Replace IP Allowlist, `POST /v1/organizations/ip_allowlist`, swaps in a new list in one atomic write. If the existing list holds three ranges and the request names two of them, the third is removed, because ranges that the request leaves out do not carry over. Enforcement is a separate matter: this call turns it neither on nor off.

**Google-managed project data controls.** These controls cover a Google Cloud project's encryption keys and storage buckets for Claude on Google Cloud's Agent Platform. The project is identified by its number in the path:

```
POST /v1/organizations/providers/google/projects/{project_number}/data_controls
```

This call, Update Google-Managed Project Data Controls, switches a control on or off, or changes the key or bucket that is set for a region. Unlike the allowlist replacement, it preserves what goes unmentioned, so controls and regions absent from the request stay as they are.